`AnthropicServiceException` belongs to the set of typed exceptions that the Claude API Java SDK places in `com.anthropic.errors`. Its neighbors there include `NotFoundException` and `RateLimitException`, and the package contains further exception classes beyond these three. A typed exception is a dedicated class for a kind of error, so Java code can name it in a `catch` clause once the class has been imported.

```java
import com.anthropic.errors.AnthropicServiceException;
import com.anthropic.errors.NotFoundException;
import com.anthropic.errors.RateLimitException;
```